**Why did `input_tokens` collapse after I enabled prompt caching?**

*My dashboard treats `input_tokens` as the size of the whole prompt. Since adding caching to our Claude API calls, it shows a few dozen tokens for requests with huge documents. Is usage reporting broken?*

The reporting is fine, but your dashboard's assumption no longer applies. With prompt caching, `input_tokens` counts only the tokens after your last cache breakpoint, the marker that ends the cached portion. Those tokens were neither read from the cache nor used to create an entry. The cached content shows up in `cache_read_input_tokens` or `cache_creation_input_tokens`.

When caching works well, `input_tokens` is typically much smaller than your total input. That distinction matters for understanding both costs and rate limits, so have the dashboard add all three fields to show full prompt size.